Before adding a stronger model as a consultant to a cheaper agent, check how frequently the agent would call it. Frequent calls can make the two-model setup more expensive than simply handing the work to the stronger model. On Chartography, a chart-reading benchmark, Claude Fable 5.1 working alone at `medium` effort reached 67.5. Claude Opus 5 at low effort, consulting Fable 5.1 on most tasks, reached 65.0, which matches it within run-to-run noise, at roughly 1.8 times the per-task cost. Those paired runs took place on August 30, 2026, with the Claude Managed Agents advisor.